Florists in a delivery network get card-message suggestions from an internal gateway that routes to whichever cloud each region uses. The gateway's author wants to know how many different ways it must label requests by shop.

The label is a user profile ID, which attributes a request to an end customer. Four platforms read it from the same header:

```
anthropic-user-profile-id: uprof_011CZkZCu8hGbp5mYRQgUmz9
```

They are Claude Platform on AWS, Claude Models on Google Cloud (Anthropic managed), Claude Models on Google Cloud (Google managed), and Microsoft Foundry deployments hosted on Anthropic. Foundry has a precondition: the organization holding the Foundry resource must first be linked to the Claude API organization that creates the user profiles. Before that link exists, a request carrying one of those IDs returns a `400`. Amazon Bedrock needs a separate code path, because it ignores this header and takes the ID in the body.